If Claude's behavior in a Slack channel doesn't line up with the settings that an audit read, check whether several workspaces of an Enterprise Grid share the channel. Sharing can leave Claude applying nothing but the organization-wide values from claude.ai, known as Slack defaults. It can also make Claude active through a different workspace that has Claude turned on for that channel. This shared-channel caveat is a known gap in audits through the Claude Tag API, a beta for Claude Enterprise organizations only.